**Q: I have a TypeScript function I'd like Claude to call from my Agent SDK app. What do I import, and what order do the arguments go in?**

Import `tool` and `createSdkMcpServer` from `@anthropic-ai/claude-agent-sdk`, and `z` from `zod`. In the TypeScript Claude Agent SDK, `tool()` takes four arguments in this order: the name Claude calls the tool by, a description Claude reads to decide when to call it, the input schema as an object of Zod fields, and an async handler whose `args` take their types from that schema.

```typescript
import { tool, createSdkMcpServer } from "@anthropic-ai/claude-agent-sdk";
import { z } from "zod";

const convert = tool(
  "convert_units",
  "Convert a value from one unit to another",
  { value: z.number().describe("Value in kilometers") },
  async (args) => {
    return { content: [{ type: "text", text: `${args.value * 0.621371} miles` }] };
  }
);

const converterServer = createSdkMcpServer({
  name: "converter",
  version: "1.0.0",
  tools: [convert]
});
```

`createSdkMcpServer` wraps the tool in an in-process MCP server that you pass to `query`.